A long-haul truck driver has just moved his family to a new state and needs two doctors: a regular family physician and a specialist for a knee that has bothered him for months. He knows nobody in town to ask. Vital Care Finder, a plugin listed in the Claude marketplace at claude.com/marketplace/plugins/vital-care-finder, is built for this kind of search. It finds and compares US doctors by specialty, medical need, location, and insurance plan, and it covers both primary care and specialist care across the United States. The driver can therefore look for the family physician and the knee specialist with the same plugin. To get started, he opens the listing and chooses "Add to Claude," which opens in a new tab.